An engineer on a ticketing marketplace exports `ANTHROPIC_PROFILE=staging` and expects her Anthropic CLI (`ant`) commands to use that profile, a named login stored on disk. The Claude API requests keep using the key already exported in her shell.

The environment variable and the flag differ in strength. When `ANTHROPIC_PROFILE` picks the profile, `ANTHROPIC_API_KEY`, `ANTHROPIC_AUTH_TOKEN` and `ANTHROPIC_BASE_URL` still win. The `--profile <name>` flag, from `ant` 2.17.0, is what makes a request ignore those three.

She has two fixes. She can pass `--profile staging` on 2.17.0 or later, or keep the variable and clear the competitors:

```sh
unset ANTHROPIC_API_KEY ANTHROPIC_AUTH_TOKEN ANTHROPIC_BASE_URL
```

The flag fix has one gap: `ant beta:worker` ignores `--profile`, so adding the flag to that command changes nothing.